**Q: Where do I find the client ID and secret that Claude Tag will use against our OAuth server? I assumed I'd paste them into the authorization server connection.**

There is nothing to paste. When Claude Tag exchanges an identity token at your token endpoint, it sends no `client_id` and no `client_secret`. On your server, register one client for Anthropic's issuer, `https://identity.anthropic.com/agents`, that accepts the JWT bearer grant without client authentication.

Other organizations are kept out by the subject check: your server confirms that every identity token belongs to your organization before issuing an access token.

Two transport limits also apply. The grant request doesn't follow redirects, so the token endpoint must answer directly, and the exchange must complete within about 10 seconds.